# Support note: Claude Science desktop app problems that need an administrator

Several problems in the Claude Science desktop app (the closed standalone app; Claude Science now lives in Claude) depend on settings that an ordinary user may not control.

| Platform | What the user sees | Who acts |
|---|---|---|
| macOS | Some of Claude's tools can't start, with an Xcode license error | An administrator account |
| Windows | App window engine couldn't be set up | IT, on a corporate network |
| Linux | `bwrap cannot create unprivileged user namespaces` | Someone with `sudo` |
| Linux | `sandboxed commands run without network access` | System administrator |
| Team, Enterprise | Setting for earlier projects grayed out, no banner | Organization admin |

On macOS, the Python from Apple's developer tools won't run until the Xcode license is accepted, typically after an Xcode update. Agree in Xcode or run `sudo xcodebuild -license accept`, then ask Claude to retry.

Windows downloads the engine from `downloads.claude.ai` on first launch. Check the internet connection, then have IT allow that domain.

The namespace error stops `claude-science serve` because the kernel or an AppArmor profile blocks the sandbox. Its text names the settings to check for Ubuntu, Debian and other distributions.

The `[sandbox]` network line appears in the serve terminal or in `claude-science logs`. The app started, but sandbox networking takes socat only from system folders such as `/usr/bin`, never from conda, pixi, a cluster module or a home folder, approved or not. Environment setup reports `Package downloads are being blocked by network policy` even on an open network, until socat is installed system-wide.

Projects made under another sign-in on the same computer stay in that sign-in's folder. They're normally reached through **Review** on the home screen banner, or next to **Access previously saved Claude Science work on this computer** under **Settings > General > Account**.